Test scores for a warehouse picking assistant look excellent, yet floor staff keep reporting confusing instructions. Digging in, the developer finds that the test script builds its own Claude API request, with a system prompt pasted in months ago. The live assistant has been edited several times since then.

The script is the runner of an eval: the piece that runs the app on each input example so that the output can be graded. A runner for a Claude-powered application must call the application's actual entry point, the same function or endpoint that production traffic goes through. When the Claude call is rebuilt from scratch inside the eval script, it silently diverges from what production does, and the eval measures the wrong thing.

The fix is to delete the copied request from the script and have the runner invoke the assistant's real entry point once for each input.